**Q: I'm new to agent orchestration. In simple terms, what does the planning system that CodeRabbit built actually do?**

CodeRabbit's planning system is a step inserted in front of code generation. Orchestration here means that it coordinates multiple Claude models. Together they analyze the requirements of a coding request and surface assumptions, the things that a developer took for granted without stating. After that analysis, the system produces a structured execution plan. The plan defines two things: what should be built and what constraints it needs to satisfy. CodeRabbit, an AI code review platform, runs all of this before any code is written, as Anthropic described in its May 27, 2026 article on the company.